A merchandising manager at a furniture chain is tired of tools that force her buyers into a new way of working and then forget everything they decided last season. She wants AI that sits inside the routines they already follow and improves over time. A.Team, listed in the Select tier on the Claude Marketplace service partners page, makes a claim aimed at that wish. The company says it builds intelligence systems "that embed into your existing workflows, learn from your decisions, and get smarter with every business cycle." That is A.Team's own description of its offering. The manager can reach the firm through its listing, which appears among the experts organizations can bring in to roll Claude out.